**I know the MCP Inspector falls back to in-memory secrets in a container without a volume. `mcpdo` must do the same thing, since it ships in the same package?**

It does not. `mcpdo`, the experimental connection client installed as a separate binary with the MCP Inspector, never falls back to the `memory` secret store and uses the file store instead. The reason is its design: its commands and its daemon run as separate processes.

So in a situation where the web client, CLI or TUI would fall back to memory, expect `mcpdo` to write a secrets file. That file is unencrypted unless you provide a key through `MCP_INSPECTOR_SECRET_KEY_FILE` (preferred) or `MCP_INSPECTOR_SECRET_KEY`.